# How to write a Claude Code hook script that checks an edited file

These steps build `.claude/hooks/api-policy.sh`, the Bash script from Claude Academy's `secure-api-review` example. Claude Code runs it as a `PostToolUse` hook, a command that fires after a matching action, with the matcher `Edit|Write`. It requires jq, the tool that reads the hook's JSON.

1. Read the edited file's path from the `.tool_input.file_path` field. Attach a fallback so that an absent or failing jq produces a warning for Claude that the edit went unchecked.
2. Leave with exit 0 when the path is not an endpoint file.
3. Move into the checkout that contains the file by stripping `/claims-api/routes/` and everything after it from the path. Exit 2 if the `cd` fails.
4. Run the check script from `$CLAUDE_PROJECT_DIR` and give it the path relative to that checkout. Capture its output in `found`.
5. When the check fails, print the rule and the captured output to stderr, then exit 2 so that Claude receives both.

```bash
#!/bin/bash
file=$(jq -er '.tool_input.file_path') || {
  echo "API policy hook: jq is missing or failed, so this edit was not checked." >&2
  exit 2
}
case "$file" in
  */claims-api/routes/*.py) ;;
  *) exit 0 ;;
esac
cd "${file%/claims-api/routes/*}" || exit 2
if ! found=$("$CLAUDE_PROJECT_DIR"/scripts/check-endpoints.sh "${file#"$PWD"/}"); then
  echo "secure-api-review rule 4: a pii field reaches a log or an error message." >&2
  echo "$found" >&2
  exit 2
fi
```

Make the file executable with `chmod +x`, and register it under `PostToolUse` in `.claude/settings.json`. The script `scripts/check-endpoints.sh` is the example repository's own, and it fails when a field tagged `pii` in the OpenAPI schema reaches a log call or a raised error.